**Q: If we get EFS access just to look around and then change our minds, I can revoke it in settings, right?**

No, there is no self-service way back. Once your organization has access to Enterprise Frontier Safeguards (EFS, in beta), removing that access means contacting your Anthropic account team.

Know what the access step does before you take it on Claude Platform on AWS. It switches on the Compliance API for your organization. It does not enable EFS anywhere: every workspace stays without EFS until an Organization Admin turns it on for that workspace, which is a separate part of the setup.